On a headset, a video editing tool could show the timeline, the preview and the clip library in separate windows. Mei-Lin wants to build that, and her team is still split between two UI frameworks, Jetpack Compose and React Native.

The hz-metavrx-layout-sdk skill, included in the Meta VR plugin on the Claude marketplace, addresses this kind of project. It builds multi-window Meta Horizon OS experiences with the MetaVrx Layout SDK, in either Jetpack Compose or React Native. Both of her team's candidates are supported, and framework selection is itself among the topics that the skill covers.

Its other listed topics include setup, anchoring, semantic offsets and window promotion. Mei-Lin adds the Meta VR plugin using "Add to Claude", with the framework question to settle first and setup to follow.